**Repeating a Cowork job with a project's context**

Jobs like a rollup at the end of each month, a brief before a meeting or a status pull on Fridays repeat, and each repetition needs the background of the work it serves. Claude Cowork handles this within a project, its workspace for one stream of work. The user opens a conversation inside that project and arranges the recurring run there. The result is a scheduled task that belongs to the project and has the project's context on each run.